A marina operator brought its own certificate when connecting Claude to the berth-reservation system. The install turned out to hold the wrong identifier, and the right destination has no record of the authority behind that certificate.

The correct MCP tunnel in Claude Enterprise has to trust the install's certificate authority (CA). For an install with a supplied CA or server certificate, an Owner opens the correct tunnel's page from **Organization settings > Tunnels** in claude.ai and looks for the CA. When it isn't there, the developer asks the Owner to add it, and then deploys the correct value.

One result changes the path: a CA that is on the page but revoked doesn't get added and has to be replaced. A CA created by setup follows separate steps. Research preview tunnels can use this procedure only on release 3.0.0 or later.